Twelve teachers have been interviewed about a grading app, and each interview has its own tidy summary. The curriculum coordinator now needs to know what they add up to. The synthesize-research skill in Anthropic's product-management plugin calls this stage cross-interview analysis, which comes after individual interviews are processed. It tells Claude to do five things:

- Look for patterns: observations that appear across multiple participants.
- Note frequency: how many participants mentioned each theme.
- Identify segments: whether different types of users show different patterns.
- Surface contradictions: places where participants disagree, which often reveal meaningful segments.
- Find surprises: whatever challenged prior assumptions.

If some teachers call bulk grading essential and others avoid it, that contradiction is worth surfacing, since it may mark two kinds of users. The coordinator can start with:

```
/synthesize-research how teachers use the grading app
```